A yoga studio owner asks why she cannot get her cash projection first and tidy the accounts afterward. The close-month skill in Anthropic's small-business plugin closes the books before forecasting for a stated reason: a forecast run on raw books inherits every miscoded expense and every unmatched settlement. Run after the close, the forecast rests on payment-timing history that is real and a fixed-cost floor that is right. The skill also tells Claude to explain this in its output, and says one line is enough. Its example is: "This forecast is built on April's closed books, so the collection timing and cost floor reflect reconciled numbers — not the raw register." The skill calls this ordering the entire reason that the work is a chain.